**Worked example: relabelling one stage of a forecast narrative**

Reports from Anthropic's Clinical Trial Forecast skill can include a stage-by-stage narrative in which each stage has grounding bullets, that is, labelled bullets giving the basis for that stage. The skill's copy-editing prompt, `copyedit_section.md`, fixes the labels Claude must use for them. Suppose a draft stage arrives with these bullet labels:

- Data: (first)
- Data: (second)
- Data: (third)
- Modeling choice:
- Alternatives considered:
- What it does to the forecast:

The prompt allows exactly four labels, each used once per stage and in a set order. The three "Data:" bullets are merged into one, with the detail for each underlying source moved into the stage's table if it has one. The labels are then renamed:

| Draft label | Edited label |
|---|---|
| *Data* | **Anchored on** |
| *Modeling choice* | **Model choice** |
| *Alternatives considered* | **Why not** |
| *What it does to the forecast* | **Swing** |

Six bullets have become four. Now suppose the draft refers to a quantity only as θ and to a scenario only by the label that the simulation model gave it. Symbols such as θ, K, W and R, parameter ids and model-assigned labels are all barred, so the editor states what the quantity is and what the scenario assumes.

If the stage's text is too terse, made of fragments and stacked parentheticals, it becomes full sentences on this pattern: "In <trial>, where …, <n> of <N> placebo patients (<x>%) …, which is why …". The bracketed citation closes the sentence. A wall of text, the other fault the prompt names, is broken into paragraphs of 2–4 sentences, each making one point and opening with a plain statement of what it establishes.

The result is returned as `section_markdown` only, starting with the input's own heading.